Rahul's consultancy keeps forming new client teams, and each one has been getting its own Claude Code configuration. This time, adding another team fails with HTTP status 400.

The beta Claude Code Managed Settings API has returned `rbac_group_order_limit_exceeded`. The RBAC Group order, the organization's ordering of member groups, already holds the most groups allowed, so another group's settings must be deleted first. Rahul lists the groups that currently have settings, picks one from a finished engagement, and deletes its settings:

```
GET /v1/organizations/claude_code/managed_settings/rbac_groups
DELETE /v1/organizations/claude_code/managed_settings/rbac_groups/{rbac_group_id}
```

The DELETE also removes that group from `rbac_group_order`, which is why it makes room. After that he can repeat the request for the new client team.